# Zoho Show in the Claude Marketplace

Zoho Show is a plugin in the Claude marketplace whose stated purpose is to "Create, edit and manage presentation decks." Its listing is found at claude.com/marketplace/plugins/zoho-show, and a user adds the plugin by choosing the "Add to Claude" button on that page.

## Building a new deck

The listing describes a conversational way of making presentations. Once Claude is connected to Zoho Show, a user describes what they need, and the presentation is built from that description. According to the listing, the deck comes together from slides, text, shapes, themes and layouts, and the user does not have to leave the chat while this happens.

## Working on existing material

Creation from scratch is only part of what the listing claims. It names three further kinds of work:

1. Restructuring a deck that already exists.
2. Refining individual slides.
3. Turning a rough outline into a polished, shareable presentation.

## The tool set

The plugin lists 24 tools, the named operations that it makes available to Claude. One of them is called `createPresentation`. The remaining 23 share the prefix `createSdkPresentation`, and the word after that prefix sorts them into three groups: Anchoring, Data and Slide. A name such as `createSdkPresentationDataUpdate` therefore reads as the shared prefix, the group (Data) and the operation (Update).